A 5xx status from the Claude API normally leads the Anthropic PHP SDK to try again, yet the status code does not always have the last word. A response can carry an explicit `true` or `false` instruction, and the SDK obeys it in place of the status. The pause before another attempt is either the time given in the `retry-after` header or a short exponential backoff. The header holding the overriding instruction is `x-should-retry`.